**Minimum versions for `blockReadsOutsideWorkingDirectories`?**

Two versions count. The key, which limits reads outside a Code session's working directories, requires Claude Desktop 1.46388.1 or later. The block itself takes effect only when the session runs Claude Code v2.1.257 or later.

An up-to-date app doesn't always guarantee the second condition. If Claude Desktop can't install its current Claude Code engine, a session may run an engine older than v2.1.257 that is still on the device. That session then runs without the block, and the app logs a warning.